**Invalidation hierarchy: own tier and below**

The invalidation hierarchy is the rule that limits the damage of a request change in Claude API prompt caching. There are three cache tiers, ordered as the prompt renders: tools, then system, then messages. A change invalidates the tier it belongs to plus the tiers beneath it, and leaves higher tiers usable. A system prompt edit, for instance, loses system and messages but keeps tools. Many parameter changes consequently preserve part of what was cached.